**My order-audit agent fetches a customer, then orders, then shipments, then refunds. Each tool is fast, so where does the time go?**

Look at the cycle around each tool. With standard tool use in the Claude API, every call is a round trip: Claude calls the tool, the result enters its context, Claude reasons, and then it makes the next call. Chaining repeats that cycle, so latency and tokens accumulate, and most of the intermediate data is never needed again.

Programmatic tool calling is the recommended choice when a task chains many calls. Claude composes the calls into a script that runs in the code execution container, results go back to the script instead of the context window, and Claude receives only the final output.